**Q: We don't always run the RFQ skill first. I assumed quote-build can only get geometry-based hours if rfq-to-quote produced the estimate. Is that so?**

No, there is a second route. In Anthropic's Claude for Manufacturing plugin, the hours step of the `quote-build` skill reads a geometry estimate that follows the contract in `shared/contracts/geometry-estimate.md`. That estimate can come from step 7 of the `rfq-to-quote` skill, or the estimator can type it in. The geometry estimate is what makes rung 3, the geometry-derived rung of the skill's hours ladder, possible. When no estimate exists from either route, there is no rung 3, and the internal sheet says that the design step did not run and gives the reason why.